**Reaching Sentry without a token in the sandbox**

A scheduled agent can query Sentry while neither its sandbox nor the model ever has the token, provided the authentication happens on the connection itself. Anthropic does this for Claude Managed Agents by attaching a vault credential to the agent's connection to the MCP server, and it renews access with the refresh token stored in that credential. In the Sentry triage quickstart from anthropics/claude-quickstarts, the credential that plays this role has the type `mcp_oauth` and is keyed to `https://mcp.sentry.dev/mcp`.